A developer named Sofia builds a scheduling assistant on Anthropic's API, and her company is the API customer. Her manager asked who would hear first if a government agency went to Anthropic looking for data about their company, and whether someone should be ready to take such an inquiry.

Anthropic's policy for governmental requests addresses API and enterprise customers specifically. When a government seeks data on an API customer or an enterprise customer, Anthropic will generally ask the requester to contact that customer in the first instance. For Sofia's company, this means the agency would typically be pointed to the company itself.

She should keep the word "generally" when she reports back, because the policy describes Anthropic's usual practice and does not promise it in every case.